**How to follow a scheduled deployment from run to session with Managed Agents webhooks**

A scheduled deployment in Claude Managed Agents starts runs on a schedule, and each run tries to create a session. Webhooks let you follow that chain without polling.

1. In Console, under Manage → Webhooks, subscribe your endpoint to `deployment_run.started`, `deployment_run.succeeded` and `deployment_run.failed`. Test with a scheduled run, because a manual run emits no `deployment_run.*` events.

2. Key your records on `data.deployment_run_id`. The `.succeeded` or `.failed` event for a run repeats the ID from its `.started` event, which lets you pair them.

3. On `deployment_run.succeeded`, fetch the deployment run and read its `session_id`. Success here means that the run created its session, and it says nothing about whether the agent's work is done. Subscribe to the session events to follow that work.

4. On `deployment_run.failed`, no session exists. Fetch the deployment run and log `error.type` and `error.message`.

5. Add `deployment.paused` to the subscription. A scheduled run that fails with a non-recoverable error, such as an archived subagent or an archived or missing environment, pauses the deployment automatically. A recoverable failure, a rate limit included, leaves it unpaused. The same webhook fires when someone requests the pause.

6. Track the session's progress with session webhooks if you want them: `session.status_run_started` for each transition to `running`, `session.status_rescheduled` for an automatic retry after a transient error, `session.outcome_evaluation_ended` for each finished iteration of the outcome grader, and `session.updated` for name or configuration changes.